**Consumer or commercial: finding the right guidance on training data**

Someone who wants to control whether their Claude data goes into model training should first check which kind of product they use. A person on a consumer plan such as Free, Pro or Max, including one who runs Claude Code from such an account, follows the Anthropic Privacy Center steps for model improvement privacy settings. A customer of Claude for Work or the Anthropic API is using a commercial product, and should look to Anthropic's separate guidance for commercial products instead of those consumer steps.